**Repeat-call handling for async tools**

Repeat-call handling covers a rare event with async tools on the Claude API: Claude calls the same tool again and doesn't use the late result, the output delivered for its earlier call. It matters when a second run would cost money or change something. In those cases the tool should make the repeat safe. It can, for example, return the job that is already running or that job's stored result, without starting the work again.